To see which connections and requests NVIDIA OpenShell allowed or denied for a Claude Managed Agents session in the claude-quickstarts OpenShell demo, first look up the sandbox by session ID (held in `$session`), then filter its log:

```sh
sandbox=$(openshell sandbox list --selector "session=$session" --names)
openshell logs "$sandbox" --source sandbox -n 500 | grep -E 'ALLOWED|DENIED' | grep -v SSH:
```

The selector works because each sandbox carries the full session ID as a label, while its name uses only the ID's last 15 characters. Both the name and the label are set by `on-work.sh`.